Two administrators at a publishing house, Kwame and Ingrid, both rearrange which teams' Claude Code settings take priority. To avoid overwriting each other, they post "editing now" in a chat channel, and sometimes one of them forgets.

The Claude Code Managed Settings API already guards against this. When Kwame reorders RBAC Groups through `POST /v1/organizations/claude_code/managed_settings/configuration`, he sends the new `rbac_group_order` along with the `rbac_group_order_version` from the read his change is based on. If Ingrid changed the order after that read, his request returns `409`. He then reads the order again, reapplies his change to it, and retries with the fresh version.

The API is in beta and open to Claude Enterprise organizations only. Both administrators need an organization-level Admin API key with the `write:claude_code_managed_settings` scope and the header `anthropic-beta: ce-claude-code-managed-settings-2026-10-06`.